**We're moving from the direct Claude API to Claude Platform on AWS. Does our server-side `fallbacks` setup carry over unchanged?**

Don't count on it. Support on Claude Platform on AWS is unconfirmed, since the docs page for server-side `fallbacks` doesn't name that platform. Handle fallbacks there with the SDK middleware, and budget that change into the migration.

The first-party Claude API, where your setup runs today, is the only platform on which server-side `fallbacks` are confirmed, and they are a beta there. Switching to a different cloud wouldn't preserve the feature either: Amazon Bedrock, Google Cloud Vertex AI and Microsoft Foundry are all listed as not supporting it.